While reviewing a colleague's pull request at an agricultural software company, Anders sees a function meant to black out one version of a saved entry. The function sends a DELETE request to the version's URL, and he wants to confirm the correct call before approving it.

In the Claude Memory Stores beta API, the documented action is to redact a memory version, and it uses POST with a `/redact` suffix:

```
POST /v1/memory_stores/{memory_store_id}/memory_versions/{memory_version_id}/redact
```

Two identifiers fill the path: `memory_store_id` names the memory store, and `memory_version_id` names the version being redacted. The API reference lists three operations for memory versions, which are list, retrieve and redact. DELETE is listed for memory stores and for memories. Anders asks his colleague to switch the method to POST and append `/redact`.